Local setup of the Managed Agents MCP server quickstart (`managed-agents/mcp-server-typescript` in Anthropic's claude-quickstarts) begins with a one-time step. The user authenticates with `ant auth login`, or sets `ANTHROPIC_API_KEY` in `.env`, and then creates the environment and stores its ID as `CLAUDE_ENVIRONMENT_ID`:

```bash
ant auth login            # or: cp .env.example .env and set ANTHROPIC_API_KEY
printf 'CLAUDE_ENVIRONMENT_ID=%s\n' \
  "$(ant beta:environments create --transform id --raw-output < environment.yaml)" >> .env
```

Optionally, the IDs of the agents that should be reachable can be listed in `ALLOWED_AGENT_IDS` in `.env`.